**Q: Sonnet and Haiku: which versions accept a JSON schema for the reply?**

In the Claude API this is called structured outputs, and these Sonnet and Haiku models support it:

| Family | Versions |
|---|---|
| Claude Sonnet | 5.6, 5.5, 5, and the earlier 4.6 |
| Claude Haiku | 5.5 and 4.5 |

Support covers the two features under that name. JSON outputs (`output_config.format`) control the format of the reply, which is what you're asking about, and strict tool use (`strict: true`) holds tool inputs to their schemas. One version-specific point: Claude Sonnet 5.6 returns a 400 when a schema contains a keyword that isn't part of JSON Schema, such as a custom `x-order`.